**Admin API key rotation when the creator departs**

Rotation means swapping an Admin API key for a new one, and in a Claude Enterprise organization it belongs in the offboarding of anyone who created such keys. The reason is that a key's secret stays usable by whoever has a copy. There are three steps, in this order:

1. Create replacement keys.
2. Switch your integrations to the replacements.
3. Delete the old keys.